Splitting a complex job into steps, carrying them out, and revising the plan as new information appears is how Claude Code handles larger tasks. The same goes for reading code whatever its language, seeing how the pieces of a system connect, and working out which changes a goal requires. All of this understanding and reasoning in Claude Code comes from the Claude models that it uses.